# Questions and answers: `claude -p` in a shell pipeline

**Can Claude Code sit between other shell commands?**
Yes. Non-interactive mode, started with `claude -p`, reads stdin up to a 10MB cap, and its response can be redirected:

```bash
cat build-error.txt | claude -p 'concisely explain the root cause of this build error' > output.txt
```

**What format does that command write?**
Plain text, because `text` is the default value of `--output-format`. The alternatives are `json`, which wraps the result with the session ID and metadata and puts the text answer in `result`, and `stream-json`, which emits newline-delimited JSON for real-time streaming.

**How does the next command get a single field from JSON output?**
A JSON tool such as jq extracts it. The first command prints the text result. The second adds `--json-schema`, which asks for output conforming to a JSON Schema, and prints the structured output:

```bash
claude -p "Summarize this project" --output-format json | jq -r '.result'

claude -p "Extract function names from auth.py" \
  --output-format json \
  --json-schema '{"type":"object","properties":{"functions":{"type":"array","items":{"type":"string"}}},"required":["functions"]}' \
| jq '.structured_output'
```

The `structured_output` field is missing when a run ends without valid structured output, so check for it first.

**What happens when the schema itself is broken?**
`claude` exits. The message is `Error: --json-schema is not a valid JSON Schema`, and the validator's diagnostic comes after it.

**Does `"format": "email"` guarantee a well-formed address?**
No. A schema containing the `format` keyword is accepted, but Claude Code regards the keyword as an annotation only and never enforces it.